Parents ask a primary school's handbook bot about uniforms and lunch payments in one message. The answer handles both topics, yet only one reference appears beneath it, because the developer removes duplicate references by comparing their links.

The handbook reaches the Claude Messages API as one `search_result` block, a citable item whose `content` array holds a text block per topic. All citations of such a result repeat its `source`, `title` and `search_result_index`, so those fields identify the handbook and cannot separate uniforms from lunches. The passage is given by `start_block_index` (first cited block, counted from 0), `end_block_index` (exclusive end) and `cited_text`, the text of those blocks. A Python key that keeps distinct passages apart includes the indices:

```python
def passage_key(citation):
    return (
        citation["search_result_index"],
        citation["start_block_index"],
        citation["end_block_index"],
    )
```

Showing `cited_text` under the handbook's title lets parents see which rule each reference points to.